**Life after setup in the On-Call Kit**

Once set up, Anthropic's On-Call Kit (anthropics/oncall-kit) runs three loops at three speeds. The per-incident loop is triage → verify → log. The weekly loop covers the handoff with on-call health, a drift check, and promotion PRs, which move recurring patterns into reference files. The quarterly loop is replay re-validation, especially after infrastructure changes. The kit says the team's time goes to reading the handoff and merging small PRs, while the judgment calls stay with humans.